**Decision Guide: Which Format Should a Small-Business Plugin Skill Deliver?**

Skills in Anthropic's small-business plugin (repository anthropics/knowledge-work-plugins) follow the plugin's artifact style guide when choosing an output format. An artifact is the house-style HTML page that a skill publishes. These questions settle the choice.

1. **Does the output deserve more than chat?** A dashboard, call sheet, checklist or set of recommendations with text to copy does, since the owner will revisit, print, hand over or paste from it. A lone number or one-line answer does not. Even when a page is built, the short answer still goes in chat.

2. **Did the owner ask for a format just now?** A one-off request such as "give me this as a Word doc" always beats the stored preference, but only for that run.

3. **What does the stored preference say?** The `Output preference` line in the `## Business context` block, captured during the `smb-onboard` skill, overrides the default. It has six values:
   - `visual artifacts`, or no line at all, means the house-style artifact.
   - `docx` means a DOCX document instead of the page, and the skill says the preference is why.
   - `md` means a markdown file instead of the page, with the same explanation.
   - `notion` means a Notion page.
   - `canva` means a Canva Doc.
   - `best for skill` leaves the call to the skill for each deliverable. Dashboards and screens become artifacts. Proposals, application narratives, redlines and anything else submitted, printed or edited elsewhere ship in the document format the skill already names.

4. **If the result is an artifact, what ships beside it?** The rule is "one page, one deliverable." Any HTML file written along the way is scaffolding and is not attached or offered. Only a genuinely different format that the skill already promises, such as an XLSX workbook, DOCX redline or PDF packet, may accompany the page.